Someone who keeps sales records in monday and wants to operate that CRM through plain-language requests can find a plugin for the job in the Claude marketplace on claude.com. The plugin is named monday CRM. Running a monday CRM in plain language is its stated purpose, and its marketplace page is at https://claude.com/marketplace/plugins/monday-crm.